**Decision guide: handling refusals from Claude Fable 5.2 in Go**

A refusal fallback is a second model that answers a request after the first model declines it on policy grounds. For Claude Fable 5.2 (`claude-fable-5-2`), fallbacks must be requested. Code that does not opt in gets a refused request that just stops. The recommended default for new `claude-fable-5-2` code is to opt in, and the mechanism depends on where the code runs.

**Claude API, or Claude Models on Google Cloud (Anthropic managed).** Use server-side fallbacks, a beta feature documented for these two platforms only. The fallback model re-serves a declined request within the same call. In the Anthropic Go SDK, call `client.Beta.Messages.New` with these fields:

```go
Betas:     []anthropic.AnthropicBeta{anthropic.AnthropicBetaServerSideFallback2026_07_01},
Fallbacks: anthropic.BetaFallbacksParamUnion{
    OfBetaFallbackArray: []anthropic.BetaFallbackParam{{Model: anthropic.ModelClaudeOpus4_8}},
},
```

**Any other platform.** Use the client-side middleware in the SDK's `lib/betafallback` package. Register it with `option.WithMiddleware(betafallback.BetaRefusalFallbackMiddleware(...))`. It keeps state for each conversation, which is supplied through `betafallback.WithBetaFallbackState(&betafallback.BetaFallbackState{})`.

**A client built with a `bedrock.With...` or `vertex.With...` option.** The middleware has an ordering requirement here. It goes into the arguments of `anthropic.NewClient` ahead of the Bedrock or Vertex option. If it comes later in the list, or is attached to one individual call, it has no effect and reports no error, so check the argument order when reviewing such a client.